Ahmed administers Slack and Claude for a logistics company and is offboarding an analyst on Friday. The analyst set up the morning status post that the dispatch channel depends on. Ahmed plans to have someone recreate it in advance, in case it vanishes with her account.

That precaution isn't needed. The post is a Claude Tag routine, standing work that Claude runs on a schedule, and it was set up in a channel. A channel's routines keep running if their creator leaves the channel, is removed from the Claude organization, or has their Slack account deactivated. If the team later wants it gone, anyone still in the channel can disable it, and `@Claude !scheduled` shows what is there.

The rule is different for routines she set up in a one-to-one direct message with Claude. Those belong to her account and are turned off when she is removed from the Claude organization.